Compare two Opus price points as they stood on September 22, 2026: $5 / $25 USD per million tokens (MTok) and $4 / $20 USD per MTok. The higher pair belonged to Claude Opus 5. The lower pair belonged to the model released that day, which could also be used with fast mode, a research preview, on the Claude API. That newer model was Claude Opus 5.5.